**Avoiding repeated work after a dropped SSH link in Claude Desktop**

Claude Desktop sometimes has no way of knowing whether Claude Code is still working on a remote machine. Two actions are risky in that state. The **Continue here anyway** button can cause the same work to run again, so look on the remote machine to see whether it completed whenever a second run is unacceptable. Running `claude --resume` there for that conversation is also to be avoided, since its process may not have exited. The error card for this situation is titled `Lost connection to Claude Code on <host>`.